Jun, a project coordinator, asks Claude Desktop to find last week's Teams conversation about a supplier delay. Instead of results he gets a message with a consent link, so he forwards it to his administrator.

In third-party deployments, Claude Desktop v2.26454.0 (2026-10-06) changed Teams chat search in the Microsoft 365 connector to need the `ChannelMessage.Read.All` permission. Without it, searches returned a message with a consent link.

The administrator's fix had three steps, in order:

1. Grant Entra admin consent.
2. Set the connector's Access setting (`scope`) to the permissions the connector already uses plus `ChannelMessage.Read.All`. The existing permissions stay in the value alongside the new one.
3. Have users reconnect the Microsoft 365 connector.

The first two steps are the administrator's. Jun's part is the third: reconnecting, then running his Teams search again.